**Q: I've been shipping software for years, but agents are new to me. My Claude agent worked when I tried it a couple of times. How do I make it dependable?**

Test it rigorously, which is the only reliable way to build an effective Claude agent. Start by creating evaluation criteria, then continuously test the agent's performance against real scenarios. Include your prompts and your tool descriptions in what you test.

Continuous evaluation gives you a feedback loop, and that loop is essential for identifying weaknesses and improving reliability. It is one of four qualities of effective agents named in the Claude Academy course "Claude with Amazon Bedrock," alongside focused tool sets running in loops, context gathered from the environment, and high-value tasks with low error costs.